**Q: My lead is worried that enabling Claude's Code Review means it will start approving PRs itself, or stop merges when it finds a bug. True?**

Neither happens. Code Review for Claude Code doesn't approve a pull request and doesn't block one. It posts its findings as inline comments on the GitHub PR, or a short confirmation comment when it finds no issues. Because it stays out of approvals and blocking, your team's existing review workflow remains intact. Code Review is available on Team and Enterprise plans, except for organizations with zero data retention enabled.